Priyanka, a freelance mobile developer, was hired to add live video lessons to a yoga studio's Android app. The studio owner gave her a Zoom login and asked which credential she needed first and where it lived.

The Android environment variables reference in the video-sdk skill of the partner-built Zoom plugin, kept in Anthropic's knowledge-work-plugins repository, answers both questions. It lists `ZOOM_VIDEO_SDK_KEY` as required and describes its use as the "Video SDK credential pair". The reference's other credential, `ZOOM_VIDEO_SDK_SECRET`, comes from the same place.

To get the value, Priyanka opens Zoom Marketplace, selects the Video SDK app, and goes to App Credentials. She copies the key shown there and sets it as `ZOOM_VIDEO_SDK_KEY` in her project's environment.